**Self-hosted runners and auto mode**

Self-hosted runners need two changes to keep using auto mode after February 16, 2027, according to Anthropic's deprecation notice of December 18, 2026. The first is an update to Claude Code 2.1.345 or later. The second is removing this setting so that actions aren't blocked:

```
CLAUDE_CODE_AUTO_MODE_SERVER=0
```

The setting turns off server-side safety checks, which auto mode will require from February 16, 2027. Anthropic refers runner operators to its runner guide.